`Compliance API is not enabled for this organization` is the 400 error that an Activity Feed request returns on Claude Platform on AWS when the Compliance API is off. To fix it, turn on the **Compliance API** toggle, wait about 1 minute, and send the request again. A response that contains a list, even an empty one, means the Compliance API is on.